`usageTags` is a beta setting in Claude Desktop managed configuration. Release v20.24353.0 (2027-01-05) raised its limit from 16 tags to 64 tags. The higher limit comes with a compatibility warning: when the list holds more than 16 tags, older versions of Claude Desktop offer no tags at all, and they can block WSL (Windows Subsystem for Linux) sessions.